**Annotated timeline: preparing for a model migration with `/claude-api build-eval`**

An invoicing team plans to move its Claude-based field extractor to a new model. A coming change of this kind, like a prompt rewrite or an added tool, is the typical reason to build an eval (inputs, a runner and a grader): the team needs to know whether the app works and whether the change helped.

**Launch.** The developer runs the `claude-api` skill's command with an argument:

```
/claude-api build-eval invoice field extraction
```

The text after the command is taken as the answer to the interview's first question, which asks what the user wants to measure. It is confirmed rather than asked again from scratch.

**First pause.** A set of input examples is proposed and approval is requested. The developer is called away and types nothing. The session waits, because silence is not a yes. On returning, the developer writes, "Yes, use these inputs."

**Second pause.** A grading method is proposed, and the developer approves it in a written sentence. The inputs and the grading method are the two sign-offs that every session requires, and they are the only places where the session waits for prose instead of a click.

**Result.** The chat shows a one-line headline and the path to `report.html`. The developer opens that file to read the individual invoices, the prompts and the score for each case, since those details are kept in the report rather than listed in the chat.